**Getting a trip planner to say what it is checking**

A travel startup's itinerary assistant searches flights, hotels and trains with Claude Fable 5.2. Between searches, the interface shows canned phrases chosen from the tool's name, such as "Searching…". The team wants Claude's own account of each step, and wants it more often.

Progress updates on the Claude API fit this goal. They are short notes written between tool calls, and asking for them in the system prompt is one way to get Claude Fable 5.2 to write them. The team could add an instruction such as:

```text
Before you call a tool, write a short note telling the traveler what you found and what you will check next.
```

The feature is in beta. The request sets `display: "updates"` and sends `thinking-display-updates-2026-08-18`; without that beta, `"updates"` returns a 400 `invalid_request_error`. Claude can still skip an update, and an empty block should display nothing.